**Q: Confused about organizations. For Claude-based login, who has to have one: me, my users, or both of us?**

You do, and your users often don't. To build signing in with Claude, a beta feature, the developer needs a Claude Console organization on the first-party Claude API (`api.anthropic.com`).

On the user side, it depends on two things. If the sign-in asks only for the account identifier, email address, and name, the user can sign in without belonging to a Claude organization. The exception is an app that is limited to your own organization. In that case the exemption doesn't apply.